**Architecture proposal, with corrections: four Google Cloud services in four languages calling the Claude API**

A team runs a Go service on Cloud Run, a TypeScript function on Cloud Functions, a Java application on GKE with Workload Identity, and a shell batch job on Compute Engine (GCE). All four will use Workload Identity Federation (WIF), exchanging Google identity tokens for Claude API access tokens.

**Proposed:** register four federation issuers, one per compute product.
**Corrected:** register one. The issuer `https://accounts.google.com` signs for Cloud Run, GCE, Cloud Functions, App Engine and GKE with Workload Identity alike. The workloads are distinguished by federation rules, which match token claims to an Anthropic service account. Google publishes its OpenID Connect (OIDC) discovery document openly, so the issuer uses discovery mode:

```json
{
  "name": "gcp",
  "issuer_url": "https://accounts.google.com",
  "jwks": { "type": "discovery" }
}
```

**Proposed:** write a shared token-refresh component for the three SDK services.
**Corrected:** the Anthropic SDKs already run the exchange and refresh loop. Go uses `option.WithFederationTokenProvider()`, TypeScript uses `identityTokenProvider` and Java uses `IdentityTokenConfig`. Should the team add languages, the names are `identity_token_provider` in Python, `IdentityTokenProvider` in C#, `identityProvider` in PHP and `.identity_token()` in Rust. Where the option takes a token provider, pass one that returns a fresh identity token from the metadata server. The SDK then calls it again and repeats the exchange ahead of expiry.

**Proposed:** the shell job exchanges once at startup.
**Corrected:** that works only while the job finishes within the access token's `expires_in`. A longer run has no SDK to renew its credential, so the script must refresh on a timer and repeat the exchange.